A single Merkle root hash can commit to all of the Access Transparency events in an organization's log on Claude Platform. Anthropic places that hash in a brief piece of text, next to the origin string that identifies the log and the log's size at that moment, and attaches a signature from at least one of the log's signing keys. A fresh document of this kind follows any growth of the beta transparency log. It is called a checkpoint.